Video Merger is a plugin listed in the Claude marketplace. Its job is to join videos that are already stored in the user's MegaScenes library into a single MP4 file. A merge takes at least 2 videos and at most 10. The user decides the order in which the videos appear in the finished file, and each of the selected videos can be trimmed, although trimming is optional.